**I'm new to this and mostly see Python examples. Can a cloud environment made with the Anthropic Terraform provider install things besides pip packages?**

Yes. In the `anthropic_beta_environment` resource, `config.cloud.packages` accepts an optional list of strings for each of six package managers: `apt` for Ubuntu/Debian packages, `cargo` for Rust, `gem` for Ruby, `go` for Go, `npm` for Node.js and `pip` for Python. An optional `type` string also exists, and its only available value is "packages".

```terraform
packages = { pip = ["pandas", "numpy"] }
```

When the environment uses the `limited` network policy, `packages` requires `networking.allow_package_managers` to be `true`, which permits outbound access to public package registries. Omitting `packages` on update preserves the existing value.